# Glossary of Inference hooks coverage terms

Inference hooks are a Claude Enterprise feature in which Anthropic asks the organization's AI security server for an allow or deny verdict. These terms describe what that server receives.

**Governed request.** An inference request behind a user's conversation or session. System prompts and tool definitions are never part of what is sent for it.

**Content outside a message.** Material such as saved preferences, project instructions, project documents or selected code. It might not be inspected.

**`tool_call` event.** A check on the tool calls in Claude's response before any of them runs, sent when **Validate tool calls** is on. It might leave out calls to some of claude.ai's own tools, such as those that end the chat, switch to a larger model, search for other tools, give Claude the user's local time, read the user's own past chats and saved memory, suggest starting research or turning on web search, or list, search for or suggest connectors, plugins or skills. Those calls and their results stay in the conversation and appear in its next `prompt` event, if there is one.

**Voice mode.** Prompts and tool calls are sent, apart from a small share of tool calls, so hooks should not be the only control for voice. A denial usually ends the call with a general error message, and the deny reason is not shown.

**Anthropic-run model call.** A call made by a feature such as Claude Approvals (beta), Claude Security scans (beta), Code Review (research preview) or smart reports. It is not governed and is not sent to the endpoint. The organization sees results without transcripts. For Claude Approvals, pull request content, classifier prompts and tool calls all stay unsent.